`DISABLE_FEEDBACK_COMMAND` and `CLAUDE_CODE_DISABLE_NONESSENTIAL_TRAFFIC` are environment variables that each turn feedback off in the Claude Code VS Code extension, with Claude Code v2.1.284 or later. Setting either one is enough. Once it is set, an attempt to open the problem report shows `Feedback is turned off by your organization's policy or this environment's settings.` and the report doesn't open. This is the same notice that an organization policy against product feedback produces.